Henrik, an engineer at a podcast studio, wants his Linux bot to capture unprocessed sound and picture from Zoom interviews. He has a credential meant for that and needs to find where it goes when the bot joins.

It goes in `JoinParam4WithoutLogin`, the join struct of the Zoom Meeting SDK for Linux. The Linux reference in the partner-built Zoom plugin (anthropics/knowledge-work-plugins) shows these token fields, each a `const zchar_t*`:

```cpp
const zchar_t* userZAK;             // Zoom Access Key
const zchar_t* app_privilege_token; // App privilege token (for raw data)
const zchar_t* onBehalfToken;       // On behalf token
```

Henrik's field is `app_privilege_token`, the one marked for raw data. The reference says raw data access requires one of host status, co-host status, recording permission from the host, or a recording token (`app_privilege_token`). `userZAK` carries the Zoom Access Key, and `onBehalfToken` carries the on behalf token.